**Auto-continue after the token budget stops a Code session**

Auto-continue is the Claude Desktop on 3P behavior, available in version 20.10192.0 or later, that resumes a Code session stopped by the `inferenceMaxTokensPerWindow` token budget. It covers local sessions and sessions on an SSH host. When the next window starts, Claude Desktop sends the session a message asking Claude to continue, even while nobody is at the device. The session keeps its permission mode, and the new tokens count toward the new window. If the next window starts more than 24 hours later, the session isn't continued.